**Q: I supervise a clinic, and I'm assuming this intake tool gives a recommendation on accepting the client that I then rubber-stamp. Is that how `/legal-clinic:client-intake` works?**

No. The client-intake skill in Anthropic's legal-clinic plugin (repository anthropics/claude-for-legal) explicitly does not decide whether the clinic takes a case. It leaves that question to the student's analysis and the professor's judgment, stating: "Claude accelerates the information-gathering and structuring, not the lawyering."

What the skill delivers is a formatted case summary. The summary carries an AI-assisted label, verification prompts and supervision routing. The student then analyzes it and the professor reviews it, so the acceptance decision is yours and your student's to reach.